# Worked Example: Tunneling an Existing MCP Server from a Remote Homespace

A developer has an MCP server on a private network and wants to test it from Claude using Anthropic's mcp-tunnels plugin. The stack will run in a remote homespace, while the Claude Console is open on a devbox. The developer starts the plugin's command with a deployment directory:

```
/create-docker-mcp-tunnel ~/work/my-tunnel
```

This runs the MCP tunnels quickstart end to end with Docker Compose and manually supplied credentials, the shortest route for local testing. The command also works with no argument.

After the command generates the certificate authority (CA), its certificate `ca.crt` has to reach the Console. The plugin's README says the simplest way is to print it with `cat <deployment-dir>/data/ca.crt` and paste the text into the Console's certificate field. This developer prefers a file. Having run `coder config-ssh`, they address the homespace as `coder.<workspace>` and run `scp` on the devbox, the machine that can SSH to the other; the README notes `scp` can't relay between two remotes.

```bash
scp coder.<workspace>:<deployment-dir>/data/ca.crt .
```

Only that certificate leaves the host, never the key files.

At the upstream step, the command wires up the existing server rather than scaffolding its verifiable FastMCP sample. It then writes `mcp-proxy.yaml` and a `docker-compose.yaml` with digest-pinned images and the cloudflared tunnel agent.

The command brings the stack up and checks the proxy and tunnel logs. The server is now reachable from Claude at `https://<subdomain>.<your-tunnel-domain>/<path>`, with nothing listening on a public port, and the command shows how to call it from Managed Agents and the Messages API.